A queue supervisor at an online learning company notices that a ticket rated medium on Monday looks different by Wednesday. The temporary fix given to the teacher no longer works, and two other schools have written in about the same fault. He asks whether the original rating should stand.

The ticket-triage skill in Anthropic's customer-support plugin tells Claude to bump priority up automatically on any of five triggers:

- The customer has waited longer than the SLA (the response time set for that priority) allows.
- Multiple customers report the same issue, so a pattern is detected.
- The customer explicitly escalates or mentions executive involvement.
- A workaround that was in place stops working.
- The issue expands in scope, with more users, more data or new symptoms.

The teacher's ticket hits the workaround and pattern triggers, so it moves up.